A student on a Linux laptop plugs in an M5Stack board and sees the setup find it without trouble. Then writing the firmware fails with `Permission denied`, and she starts to suspect a bad cable or a dead board.

The m5-onboard skill from the cwc-makers plugin tells users to check permissions before blaming hardware. On most Linux distros, an account can open the serial devices `/dev/ttyUSB*` and `/dev/ttyACM*` without sudo only if it belongs to the right group. The skill gives that group as `dialout` on Debian, Ubuntu and Arch, and as `uucp` on Fedora.

Her experience matches the symptom that the skill describes for missing membership: `detect.py`, the port discovery script, finds the port, but the flash step stops with `Permission denied` or `Could not open port`. Checking whether her account is in the group comes before swapping any parts.